Native-type schemas are an option for structured outputs in the Claude SDKs. Structured outputs make Claude reply with JSON that follows a schema, and that schema can be written as a type in your language rather than as raw JSON schema. TypeScript takes a Zod schema, C# takes a class or record, Go takes a struct (in beta), Java takes a class, and PHP takes a class that implements `StructuredOutputModel`. In each case the SDK produces the JSON schema from your type and converts Claude's JSON back into that type.